Printing what Claude wrote for a finished Message Batch takes an outer loop and an inner loop in TypeScript. The outer one walks the results and skips any whose type isn't `"succeeded"`. The inner one walks the content blocks of the reply and logs those of type `"text"`. The outer loop draws on `client.messages.batches.results()`, and the inner loop reads `result.result.message.content`.

```typescript
import Anthropic from "@anthropic-ai/sdk";

const client = new Anthropic();

async function printReplies(id: string) {
  for await (const result of await client.messages.batches.results(id)) {
    if (result.result.type !== "succeeded") continue;
    for (const block of result.result.message.content) {
      if (block.type === "text") console.log(block.text);
    }
  }
}
```